A market-research tool runs sessions that contain several separate lines of work, and its developer wants a debugging panel that shows each line by itself, follows it live, and tidies it away afterwards. Her draft includes a trash button that she cannot wire to any call.

Claude Managed Agents (beta) exposes these as session threads. In Python and TypeScript, `client.beta.sessions.threads.list` enumerates them, `retrieve` fetches one, and `archive` retires it. Threads have no delete method, so the trash button becomes an archive button.

A thread's events have their own methods: `client.beta.sessions.threads.events.list` for a listing and `client.beta.sessions.threads.events.stream` for the live view.

In Go, the equivalents under `client.Beta` are `Sessions.Threads.List`, `Get` and `Archive`, plus `Sessions.Threads.Events.List` and `StreamEvents`.